**Q: I just cut Session idle timeout from 60 minutes to 15 in Claude for Government. Does everyone get 15 right now?**

Only people signing in from now on get it immediately. A shorter **Session idle timeout** applies at once to new sign-ins, while members who are already signed in move to the shorter value within the timeout period their session already had. In your case, a member whose session began under the 60-minute setting will be on 15 minutes within 60 minutes. The setting is also a restriction, so levels below the tenant can tighten it but not loosen it: if the tenant sets 30 minutes, an organization's 15 works and a 60 has no effect.